**How a Managed Agents session finds a repository's skills**

Skills kept in a repository can be picked up by Claude Managed Agents as a session begins. Per Anthropic's announcement of August 7, 2026, this applies to a mounted repository, and the discovery covers any skills that sit in one particular folder when the session starts. A team that wants its repository's skills found this way places them in:

```
.claude/skills
```